**Worked example: a signature error while joining a Zoom meeting on Android**

A developer is adding a join-meeting flow to a native Android app and has the partner-built Zoom plugin for Claude, from Anthropic's anthropics/knowledge-work-plugins repository. The relevant skill is `zoom-meeting-sdk-android`. It carries the setting `user-invocable: false`, and this task corresponds to its trigger "join meeting android". The other five triggers are "start meeting android", "meeting sdk android", "zoom android sdk", "android default ui" and "android custom ui".

The skill's reading order puts `android.md` first. After it come `concepts/lifecycle-workflow.md` and `concepts/architecture.md`, and the fourth entry, `examples/join-start-pattern.md`, is the example for the join and start pattern the developer wants. The list continues with `scenarios/high-level-scenarios.md`, three reference files (the Android reference map, environment variables, and versioning and compatibility), and finally `troubleshooting/common-issues.md`.

Suppose the join attempt fails because of a mistake in the signature or the JWT (JSON Web Token). The skill has a routing note for this case. It tells Claude to chain with two files that lie outside the Android folder:

```
../../oauth/SKILL.md
../references/signature-playbook.md
```

The first is the Zoom plugin's OAuth skill, and the second is the Meeting SDK signature playbook.

If the developer wants to consult Zoom's own material as well, the skill's key sources give two addresses. The API reference is at https://marketplacefront.zoom.us/sdk/meeting/android/index.html, and the Zoom Meeting SDK for Android docs are at https://developers.zoom.us/docs/meeting-sdk/android/.